Scanning an artifact for vulnerabilities, verifying its provenance and running curation checks on it are tasks that can be handled from Claude Code. So are governing MCP tools and AI assets, viewing build and artifact metadata, and administering projects, for example by creating repositories or managing permissions. All of these are listed as key capabilities of the JFrog plugin, JFrog's official plugin in the Claude plugin marketplace.